**Q: I'm writing my first few Agent Skills for Claude. Is there a recommended style for the name?**

Consider the gerund form, meaning a verb plus -ing. An Agent Skill gives Claude an activity or capability, and a gerund name states that activity plainly. Good examples are `processing-pdfs`, `analyzing-spreadsheets`, `managing-databases`, `testing-code` and `writing-documentation`.

The style is a suggestion, but the character set is a rule. The `name` field in the YAML frontmatter of `SKILL.md`, the Skill's main file, may contain only lowercase letters, numbers and hyphens. That rules out spaces, capitals and underscores, so write it like this:

```yaml
name: processing-pdfs
```